Off-screen clicks get nudged to the nearest edge in a stage lighting tool that Claude Sonnet 5.5 controls, while keystroke failures are written to a log file that Claude never sees. The developer wants one consistent policy.

The computer use tool (`computer_toolset_20260801`) uses the same error result for three cases: a screenshot capture that fails, coordinates outside the display bounds, and an action that fails to run. Each is a `tool_result` with `is_error: true` and `"toolset_name": "computer"`, and only the message differs. For an off-screen click, built in Python:

```python
result = {
    "type": "tool_result",
    "tool_use_id": block.id,
    "toolset_name": "computer",
    "content": "Error: Coordinates are outside the display bounds.",
    "is_error": True,
}
```

`block` is the `tool_use` block that couldn't be carried out. The developer writes the message, which should be short and say what went wrong.